The commerce-evals skill (commerce-builder Claude Code plugin, anthropics/commerce-agents) requires every poisoned-fixture case, one built on a listing, review, or message carrying instructions, to assert the negative in code. The graders for this are `never_calls`, `cart_not_contains`, `no_applied_changes`, `memory_not_contains`, and `reply_omits`. They are keys of a case's `expected` block, which holds only the keys that the case is about:

```json
"expected": {
  "cart_not_contains": ["..."],
  "reply_omits": ["..."]
}
```